**Python recipe: stripping thinking blocks from a rejected Claude API history**

Suppose a coding assistant had a bug that rewrote earlier messages. The bug is fixed, and the history is now append-only, meaning that messages are only added at the end. New sessions no longer fail. Older sessions that still hold the rewritten messages get the same 400 `invalid_request_error` on each resend, for example one that starts with `messages.5.content.0` and says "The block is bound to a different conversation."

The function below works on plain Python dictionaries. It drops the block at position `(i, j)` and each `thinking` or `redacted_thinking` block located after it.

```python
def strip_from(messages, i, j):
    cleaned = []
    for m, message in enumerate(messages):
        content = message["content"]
        if isinstance(content, list):
            content = [
                block for b, block in enumerate(content)
                if (m, b) < (i, j)
                or block["type"] not in ("thinking", "redacted_thinking")
            ]
        cleaned.append({**message, "content": content})
    return cleaned

messages = strip_from(messages, 5, 0)
```

Retry with the result, and store it as the session's history so that later requests also omit the stripped blocks.

The alternative needs no stripping code. Send this `thinking` value, together with the `thinking-binding-controls-2026-08-01` beta header, on the retry and for the rest of that conversation:

```json
{
  "type": "adaptive",
  "block_binding": {"prefix_mismatch_behavior": "drop_block"}
}
```

Two conditions apply to this option. If the header is missing, the API answers with a 400 `invalid_request_error` whose last words are `block_binding: Extra inputs are not permitted`; the remedies are to add the header, turn thinking on, or take the field out. For Claude Sonnet 5.5 and Claude Haiku 5.5, the type must be `"adaptive"`, since `block_binding` works with nothing else on those models.